Hana maintains an agent for a university library. She gave it two tools of her own: one looks up catalogue records and one returns event listings. She wants the agent to follow links from the catalogue tool and ignore links from the other.

Her agent is an `anthropic_beta_agent` resource in the Anthropic Terraform provider, and the setting she needs is `client_tool_results`, under `tools.agent_toolset_20260401.configs.web_fetch.url_sources`. It sets which custom tools' results contribute URLs that the web_fetch tool may fetch. The choices are "all", which is the default, "none", or an `only` or `except` list. An `only` list names the tools whose results contribute, which fits her case:

```terraform
url_sources = {
  client_tool_results = {
    only = { tools = [{ name = "catalogue_lookup" }] }
  }
}
```

Each name in a list must be a custom tool in the same `tools` array, so `catalogue_lookup` has to be defined among this agent's tools.